# Four Claude API requests compared by their headers

Requests that look similar can call for different headers when they are sent to the Claude API over raw HTTP. The full set has five members: `Content-Type`, `x-api-key`, `anthropic-version`, `anthropic-beta` and `anthropic-workspace-id`. The last two are conditional. `anthropic-beta` carries beta feature IDs, and `anthropic-workspace-id` carries a workspace ID that starts with `wrkspc_`.

| Request | Key scoped to the whole organization? | Beta feature? | `anthropic-beta` | `anthropic-workspace-id` |
| --- | --- | --- | --- | --- |
| A: Messages API call | No | No | Not required | Not required |
| B: Messages API call | Yes | No | Not required | Required |
| C: Messages API call | Yes | Yes | Required | Required |
| D: Admin API call | Yes | No | Not required | Refused |

**A against B.** The bodies may be identical. Only the key's scope differs, and that scope is what makes the workspace header necessary for B.

**B against C.** Turning on a beta feature adds `anthropic-beta`. Request C is the case that needs every one of the five headers: it uses a beta feature, its key covers the whole organization, and it is not an Admin API request.

**B against D.** The scope of the key is the same, yet the outcome for `anthropic-workspace-id` is reversed. The Admin API refuses the header that B cannot go without.

The last pair shows why "organization-wide key, so always send the workspace ID" is an unsafe rule. A developer who applies it everywhere builds B and C correctly and builds D wrongly. The accurate rule has two parts: with an organization-scoped key, send `anthropic-workspace-id`, and leave it off Admin API requests.